**Locating a Managed Agents resource on the SDK client**

Creating a session in Claude Managed Agents is written `client.beta.sessions.create` in both Python and TypeScript, and `client.Beta.Sessions.New` in Go. Fetching one is `sessions.retrieve` in the first two languages and `Sessions.Get` in Go. The example shows the general pattern: identical method names for Python and TypeScript, capitalized names for Go, with `New` for creating and `Get` for retrieving. In all three languages, every Managed Agents resource is reached through the `beta` namespace.